Attendees of Anthropic's Picking the Right Model workshop take one of two routes, depending on whether they bring an LLM eval. People with an existing eval aim the `eval-audit-and-sweep` skill, which audits an eval and sweeps it across models and inference parameters, at that code and need no further install guide. People without one install τ-bench as a stand-in. The instructions for that fallback route live in `rightmodel/TAU_BENCH_SETUP.md`, part of the anthropics/cwc-workshops repository on GitHub.